**How to Prepare a Broadcast Campaign with the Resend Connector**

The Resend connector in the Claude marketplace lets an AI agent handle an audience and a campaign in Resend. One workable order of steps follows.

1. **Define custom attributes.** Contact properties are custom attributes attached to contacts. The connector can create, list, get, update and remove them, and `create-contact-property` is the tool that adds one.

2. **Bring in the contacts.** Ask the agent to run a CSV contact import, or to add people one at a time. Contacts can be created, listed, retrieved, updated and removed.

3. **Organize the audience.** Audience segments can be created, listed, retrieved and removed. Subscription topics allow those four operations and can also be updated. The connector manages each contact's segment memberships and topic subscriptions, and `add-contact-to-segment` places a contact in a segment.

4. **Create the broadcast.** A broadcast is a Resend campaign, and `create-broadcast` makes a new one. Broadcasts support personalization placeholders and preview text.

5. **Work on the draft in the visual editor.** The Resend dashboard has a visual editor, which the agent joins with `connect-to-editor` and leaves with `disconnect-from-editor`. The agent can read a draft's content while collaborating on broadcasts and templates.

6. **Send or schedule.** The connector can send the broadcast, and scheduling is supported. Broadcasts can also be listed, retrieved, updated and removed through the connector.